`"cache_control": {"type": "ephemeral"}` on the last system text block caches a large system prompt that many Claude API requests share. The marker is a prompt caching breakpoint, and it covers the rendered prompt up to its position.

```json
"system": [
  {"type": "text", "text": "<large shared prompt>", "cache_control": {"type": "ephemeral"}}
]
```

Requests that include tools are covered too. Tools render before `system`, so this single marker caches tools and system together.